**The default AWS SDK credential chain in Claude Code**

The default AWS SDK credential chain is what Claude Code uses to obtain AWS credentials when it runs on Amazon Bedrock. Some machines already supply credentials to that chain, for example through an Amazon EC2 instance profile or Amazon ECS task credentials. On such a machine you can skip the manual setup step of configuring AWS credentials and go on to the next step.